**Where an ampersand breaks a generated deck**

An ampersand is safe in most text passed to `pptxgenjs`: slide text, notes, section titles, `objectName`, `title`, `subject` and `author` all get escaped by the library. Two fields receive no such treatment, and a value like `"Harrow & Sons"` in them makes `docProps/app.xml` or a slide layout unparseable. The character must be typed as `&amp;` in those fields and also in the `masterName` that matches the layout. Anthropic's `pptx` skill in the anthropics/skills repository identifies the two as `pres.company` and the `title` of a `defineSlideMaster()` call.